Which Claude models can still be given a sampling value? On API version `2023-06-01`, two groups honour `temperature`, `top_p` and `top_k`. One is available only through cloud platforms: older models still served on Amazon Bedrock or Google Cloud Vertex AI, where retirement dates are the platform's decision. The other is the Claude 4.6 / 4.5 line, made up of Opus 4.6, Sonnet 4.6, Haiku 4.5 and Opus 4.5, the last of which retires on 2027-01-22. The list is empty on API version `2026-10-21`.